**How Claude Code combines sandbox lists across files**

Sandbox lists from the different settings files that a Claude Code session loads are merged together, apart from sources that are locked out or excluded. An organization that wants only its own entries to count toward readable paths or allowed domains can lock those lists to managed settings. For the `allowRead` list, the lock is `allowManagedReadPathsOnly`, and for allowed domains it is `allowManagedDomainsOnly`.